**Q: My understanding is that I have to host prober.js and the wasm loader myself before the Zoom Probe SDK's `startToDiagnose` will work. Is that right?**

No, both of those URLs are optional. In the Zoom Probe SDK (`@zoom/probesdk`), the first two arguments of `prober.startToDiagnose` let you point at your own copies: `jsUrl` is for a custom hosted prober.js, and `wasmUrl` is for a custom hosted prober.wasm loader. The Comprehensive Network Diagnostic Pattern example, part of the Zoom plugin in Anthropic's knowledge-work-plugins repository, passes empty strings for both:

```javascript
const jsUrl = "";   // optional custom hosted prober.js
const wasmUrl = ""; // optional custom hosted prober.wasm loader
```

It then hands those two empty values to `startToDiagnose` along with the config object and the stats callback.